An advertising agency signs new clients every week, and someone types each client's name by hand into the list of labels that staff apply to their Claude projects. A developer wants the agency's onboarding tool to check the list and extend it automatically.

Project tags in the Claude Admin API (beta, header `ce-project-tags-2026-10-09`) cover this. A tag key is the label's name, and it can have a list of values. Four endpoints under `https://api.anthropic.com/v1/organizations/apps` work with tag keys:

```
GET  /project_tag_keys                              List Project Tag Keys
GET  /project_tag_keys/{project_tag_key_id}         Get Project Tag Key
GET  /project_tag_keys/{project_tag_key_id}/values  List Project Tag Values
POST /project_tag_keys/{project_tag_key_id}/values  Add Project Tag Value
```

The tool lists the tag keys to find the client key, reads that key's values to see whether the name is present, and posts the new name when it is missing. Each `POST` adds one value.